On October 29, 2026, organizations with an Enterprise or API account type gained a new way to see how many tokens they use and what that usage costs. Anthropic's Claude changelog entry of that date carried a Beta label and the headline "The Usage and Cost Analytics API is now available in beta." The release was therefore a beta launch of the Usage and Cost Analytics API.